**Detecting bulk transfers of repository contents**

Bulk transfers of repository contents were singled out in the Claude Code 2.1.154 changelog as the kind of data exfiltration whose detection had particularly improved. For VS Code users, the release dropped a prerequisite, so the mode picker listed auto mode without the bypass-permissions setting. The component credited with the improved exfiltration detection was Claude Code's auto-mode classifier.